`ListWebhooks`, `GetWebhook`, `CreateWebhook`, `UpdateWebhook`, `DeleteWebhook` and `RotateWebhookSecret` form the complete webhook set in AWS IAM for Claude Platform on AWS (service prefix `aws-external-anthropic`). The set has no archive action. Each of the six authorizes one route:

| Action | Route |
| --- | --- |
| `ListWebhooks` | `GET /v1/webhooks` |
| `GetWebhook` | `GET /v1/webhooks/{id}` |
| `CreateWebhook` | `POST /v1/webhooks` |
| `UpdateWebhook` | `POST /v1/webhooks/{id}` |
| `DeleteWebhook` | `DELETE /v1/webhooks/{id}` |
| `RotateWebhookSecret` | `POST /v1/webhooks/{id}/regenerate_signing_secret` |